# `metadata_only` and `content`, the two tracing modes

`metadata_only` and `content` are the Anthropic SDK's names for the two content modes in Claude API OpenTelemetry tracing.

| Mode | SDK value | Prompts and responses in spans | Default |
|---|---|---|---|
| Metadata only | `metadata_only` | No | Yes |
| Full content | `content` | Yes | No |

A mode belongs to each destination that the API exports spans to and to each SDK client. You pick a destination's mode while adding the destination, and a client's mode while configuring the SDK.